**Is there one place to see which plugins and skills our people actually use?**

*I'm an Owner on a Claude Team plan and we've piled up a lot of plugins. Clicking into each one to check usage is getting old.*

Yes. In a Claude Team or Enterprise organization, open **Organization settings** and go to the **Inventory** tab of **Plugins & skills**. If your layout has a **Library** group instead, use the **Plugins** page, which lists the same things. That list gives you a single usage view across all of your organization's plugins and skills. To find the popular items, read the **Users (30d)** column, or set **Sort** to **Most users** so the heavily used ones rise to the top.